To change which administrative areas a custom role can access on a Claude Enterprise plan, the role itself is edited. Giving a member access to privacy or billing while leaving them outside the Owner role is one example of such a change. Custom roles, together with their admin permissions, are edited under Organization settings > Roles.